**I read a resource from my MCP server and want to include it in a message to Claude. Is there a function for that?**

There is one among the Anthropic SDK's client-side MCP helpers, which serve apps that manage their own Model Context Protocol (MCP) client. It converts an MCP resource to a Claude API content block, which you can include in a message. Python calls it `mcp_resource_to_content(resource)`, imported from `anthropic.lib.tools.mcp`. The names elsewhere are:

- TypeScript: `mcpResourceToContent(resource)`
- C#: `BetaMcp.ResourceToContent(resource)`
- Go: `mcp.ResourceToBlock(resource)`
- Java: `BetaMcp.mcpResourceContents(resource)`
- PHP: `BetaMcp::resourceToContent($resource)`
- Ruby: `Anthropic::Mcp.resource_to_contents(resource)`